**One setting behind Socratic drills, IRAC practice and cold-call prep**

Whether `/law-student:socratic-drill`, `/law-student:irac-practice` and `/law-student:cold-call-prep` press a student without supplying answers, or explain first and test afterward, depends on a single preference in Anthropic's claude-for-legal law-student plugin. The first mode is named drill-me and the second explain-to-me. Students may change modes for a given session, and the standing default comes from their answer in Part 2 of the plugin's cold-start interview, `/law-student:cold-start-interview`.